The test task is the last item on Claude Tag's day-one checklist, and it verifies the setup of Claude in Slack. Ask Claude Tag to file a ticket or create a draft document in a connected tool. Then open that tool's own audit log and confirm the action appears there under Claude Tag's account, the one the organization created for it in that tool.